**Q: Wasn't Claude Sonnet 5's $2/$10 price just a launch promo? I'm nervous about building on it if the discount is temporary.**

It started out that way but is no longer temporary. At launch, Anthropic announced $2 per million input tokens and $10 per million output tokens as introductory pricing for Claude Sonnet 5 through August 31, 2026. An increase to $3 input and $15 output per million tokens was scheduled for September 1, 2026.

That increase will not occur, and $2/$10 is now the standard price of Claude Sonnet 5. Any forecast that steps up to $3/$15 on that date overstates both rates by 50 percent, so you can remove the step and plan on $2 for input and $10 for output.